**Q: We're writing a small admin tool in Rust that sets up workspaces for our Anthropic organization, changes them now and then, and shows a list of them. What does the SDK have for that?**

The Anthropic Rust SDK puts those operations on `client.organization().workspaces()`. Set up a workspace with `create(WorkspaceCreateParams)`, which sends `POST /v1/organizations/workspaces`. Build your list view on `list(WorkspaceListParams)`, which sends `GET /v1/organizations/workspaces`.

For one workspace, `retrieve(WorkspaceRetrieveParams)` sends `GET /v1/organizations/workspaces/{workspace_id}`, and `update(WorkspaceUpdateParams)` sends `POST` to that same path. The fifth method, `archive(WorkspaceArchiveParams)`, sends `POST /v1/organizations/workspaces/{workspace_id}/archive`.

Awaiting `list` returns `Page<Workspace>`. Awaiting `create`, `retrieve`, `update` or `archive` returns a `Workspace`.